Batch API routing on Claude Platform follows a single rule based on who is waiting. When nobody is waiting on a response, the request goes through the Batch API, which takes 50% off every token and returns results within 24 hours. When someone is waiting, the request stays on the interactive path. Batching is unavailable for fast mode, message threads, and Claude Managed Agents sessions.